The file-handling function for a bakery's production scheduler is finished, and so is the API call. What the developer lacks is the glue: picking Claude's file requests out of a reply and packaging the outcome to send back.

For the text editor tool, a Messages API response carries a list of blocks in `response.content`, and those whose type is `tool_use` are the calls to run. In Python, loop over the list, test `content.type`, and pass each matching block to the handler, here `handle_editor_tool`, the app's own function that performs the requested command:

```python
for content in response.content:
    if content.type == "tool_use":
        result = handle_editor_tool(content)

        tool_result = {
            "type": "tool_result",
            "tool_use_id": content.id,
            "content": result,
        }
```

The `tool_use_id` field takes the block's `content.id`, and `content` holds whatever the handler returned. The `tool_result` then goes back to Claude in a `user` message.